**Q: Claude Code gives up on a slow website with `No data for <n>s. The site or this network isn't answering.` Can I make it wait longer? I assume that the setting is in seconds, like the message.**

You can extend the wait, but the setting is in milliseconds, not seconds. If the site is slow, set the `CLAUDE_CODE_WEBFETCH_SILENCE_MS` environment variable to a longer time. For example, this sets an illustrative value of 120,000 milliseconds, which is two minutes:

```bash
export CLAUDE_CODE_WEBFETCH_SILENCE_MS=120000
```

This fix is meant for the case where the site is slow. The message also names the network as a possible cause.